Three AWS values sit in Mei's terminal: an access key ID, a secret key and a session token. She is an IT administrator relabelling the collector that receives her organization's Claude traces. The first two values fit into curl's `--user` option, and she can't see where the third one goes.

On Claude Platform on AWS, the beta Claude API operation Update a Telemetry Destination takes the session token as a request header named `x-amz-security-token`. A telemetry destination is an OTLP/HTTP endpoint for exported OpenTelemetry spans. The credential lines of the curl command are these:

```bash
--aws-sigv4 "aws:amz:$AWS_REGION:aws-external-anthropic" \
--user "$AWS_ACCESS_KEY_ID:$AWS_SECRET_ACCESS_KEY" \
-H "x-amz-security-token: $AWS_SESSION_TOKEN"
```

The key pair goes into SigV4 signing, and the value of `AWS_SESSION_TOKEN` travels in the header. Mei's request goes to `https://aws-external-anthropic.$AWS_REGION.api.aws/v1/organizations/telemetry_destinations/$DESTINATION_ID` with her new `display_name` in the JSON body.